"AI Fluency for Creative Work," a Claude Academy course, builds in stages. Each stage adds a tool, and learners use that tool on their own creative work. The opening lesson sets the stance of beginning with no AI use. The second lesson brings in the first analytical tool, the Creative Value Lens, which supplies vocabulary for what a creator's work is for.